**Beta header and availability for tool permission policies**

*My lead says permission policies are generally available and only work on the first-party Claude API. Can someone confirm before I write this up?*

Both parts are wrong. Permission policies belong to Claude Managed Agents, which is in beta and uses the beta header `managed-agents-2026-04-01`. The feature is offered in beta on four platforms:

- Claude API
- Amazon Bedrock
- Claude Platform on AWS
- Claude Models on Google Cloud (Anthropic managed)

Add a caveat for Amazon Bedrock, where some permission behavior works differently. For example, an agent toolset or MCP toolset that a Bedrock request sends with no policy gets `auto` (the server decides whether to allow, deny or ask), or `always_ask` (each call waits for approval) where `auto` isn't available.